**Q: How do I get Claude Desktop onto our Windows VDI pool?**

Deployment on Windows virtual desktops (VDI) has two parts: add the app to your base image, and persist its data.

1. **Base image**: with administrator rights, run the provisioning command that adds the MSIX package to the image. The command is in [Deploy Claude Desktop for Windows](https://support.claude.com/en/articles/12622703-deploy-claude-desktop-for-windows).
2. **User data**: on non-persistent virtual desktops, persist each user's Windows profile, including `Claude-Data`, `Claude-3p`, and `Packages\Claude_pzs8sxrjxfjjc` under `%LOCALAPPDATA%`.

Roaming profiles exclude `%LOCALAPPDATA%` by default, so add a profile container or another tool that persists it. Without those folders, users lose Claude Desktop's data at each Windows sign-in.